**Who writes which file in a hill-climbing project?**

Knowing the producer of each file shows where to look when one is missing. In `/claude-api hillclimb`, a Claude-powered app is changed and re-scored on a fixed eval each round, and round N keeps its files in `vN/`.

| File | Produced when | Contents |
|---|---|---|
| `vN/change.patch` | the change is applied | the round's diff |
| `vN/skill.md` (or the system prompt) | the change is applied | full post-change artifact |
| `vN/results.jsonl` | the eval runs | one result per case |
| `vN/summary.json` | the eval runs | the aggregate |
| `vN/traces/<id>_rep<k>.json` | the eval runs | a transcript for each case and rep |
| `trajectory/scores.tsv` | the report is built | regenerated scores |

The first two rows record the same change for different uses. The patch makes a clean revert possible, and the snapshot makes the round readable by itself, with no earlier patches to replay.

The run files always cover the complete eval set at the chosen rep count. That constancy is the reason a score from round 2 can be set directly beside one from round 7.

Traces include the held-out test cases, since the report and the final before/after pairs draw on them. Test data stays protected because the Analyze step hands over only the train files, not because anything is kept off disk.

The last row is derived output. The full or lite report builder regenerates `trajectory/scores.tsv` from the round files, and the eval runner does not write it.